A professor finds the cautionary labels on his students' drafts repetitive and asks which of them he could strip out.

The customize skill in the legal-clinic plugin, from Anthropic's anthropics/claude-for-legal repository, calls five safeguards load-bearing and says they should not be removed:

- the "NOT final work product" framing on `/draft`
- plain-language standards on client-facing outputs
- "does NOT decide case acceptance" on `/client-intake`
- "NOT substantive advice" on `/client-letter`
- the scaffold-not-analysis framing on `/memo`

The skill's reason is that students ship work product. If the safeguards go, the risk rises that student work reaches a client without supervisor review. When he raises the idea in `/legal-clinic:customize`, Claude flags the degradation and confirms the trade-off with him.